**Reading the time an agent was archived**

The moment an agent became read-only is reported in the response to the archive request in the Claude Managed Agents beta. The timestamp's field name depends on the SDK language: C# and Go code reads `ArchivedAt`, Java and PHP code reads `archivedAt`, and Python code reads `archived_at`. In Python, with an SDK `client` and an existing `agent`, the response comes from `client.beta.agents.archive`:

```python
archived = client.beta.agents.archive(agent.id)
print(archived.archived_at.isoformat())
```